**A report cluttered with the same harmless entry**

Ken, a QA engineer, reviews the list of rule breaches produced by his test agent's confined commands. Nearly every command produces a line about `/etc/hosts` that he has already examined, and he has been filtering those lines out by hand.

The TypeScript Agent SDK handles this with the `ignoreViolations` field of `SandboxSettings`, the object passed as the `sandbox` option of `query()`. It has the type `Record<string, string[]>`, defaults to `undefined`, and names violations to leave out of the sandbox's violation report. Each key matches part of a command, or `*` for every command, and each value lists text to match in a violation line:

```typescript
sandbox: {
  enabled: true,
  ignoreViolations: { "*": ['/etc/hosts'] }
}
```

This entry hides violations that mention `/etc/hosts` for all commands. Replacing `*` with part of a command narrows it to matching commands.